Shoppers on a garden-centre site see nothing while the assistant looks things up, and the support lead asks whether it could say in a few words what it is doing.

The anthropics/commerce-agents repository provides for this with a `status` argument. Every tool that is not a presentation tool may take `status` as its first argument, added by `with_status` in `commerce_common/execution.py`. The field itself is bare, and the prompt describes it once, in `status_rule`. Its value is a few words for the person waiting. The executor drops it before the call runs, so the tool never receives it. The runtime emits it as the `label` of the `tool_call` event, and the web layer shows it as the activity line. The MCP servers build their tools without this argument.